A public library in Helsinki wants a catalog assistant for patrons who speak Finnish, Somali and Russian. Its developer finds none of the three in Anthropic's Global-MMLU score table and wonders whether Claude can serve them at all.

Absence from that table doesn't mean lack of support. Claude is capable in many languages beyond the benchmarked ones, and it processes input and generates output in most world languages that use standard Unicode characters. Multilingual support is available on every Claude model.

Quality isn't uniform, however. Performance varies by language: it is particularly strong in widely spoken languages, and Claude keeps meaningful capabilities in languages with fewer digital resources. Developers should therefore test the languages their use case needs. The developer gathers real patron questions in all three languages, runs them through the model she plans to ship, Claude Sonnet 5.6, and has speakers review the answers.